Gusto adopted Claude Code auto mode to end the permission fatigue that was pushing its engineers toward bypassing permission checks entirely, according to Anthropic's article of August 7, 2026. Auto mode routes each tool call through a classifier instead of showing a permission prompt, and a denial occurs when that classifier blocks an action. About 10% of Gusto's sessions since mid-May included a classifier denial. Anthropic presented the figure as evidence that the classifier does real work without slowing legitimate tasks.